A consultancy is closing a Slack workspace it used for a finished client engagement. Yuki wants Claude gone from it entirely, along with what it stored, and is wondering whether to remove it channel by channel.

Uninstalling the app is the most complete way to stop Claude Tag, the Claude app in Slack. It removes Claude from the workspace and deletes the workspace's Claude data the same way disconnecting the workspace does.

Slack Enterprise Grid has an exception. The deletion applies when the app was installed on an individual workspace and is uninstalled there. If the Grid is connected to Claude and an org-wide installation also includes that workspace, Claude keeps working there and the data might not be deleted. To have it deleted, Yuki asks a Slack Org Owner or Org Admin to remove the workspace from the org-wide installation before she uninstalls.